**Where the Code tab's `@` file list comes from**

When a user types `@` in a local session of Claude Desktop's Code tab, the files offered come from a list the picker assembles on its own. The Code tab stands in for the terminal interface, so two Claude Code keys go unused by this picker while remaining valid for terminal sessions. A custom command configured in `fileSuggestion` is never executed by it, and the value of `respectGitignore` is never consulted.